# Predict the outcome: four failures in the Anthropic Rust SDK

Each scenario assumes the beta Anthropic Rust SDK with default retry settings. A failed call returns a `CallError`, and this handler inspects it:

```rust
match client.messages().create(params).await {
    Ok(message) => println!("{}", message.text()),
    Err(CallError::Api(error)) if error.kind() == ApiErrorKind::RateLimit => {
        eprintln!("Rate limited: {error}");
    }
    Err(CallError::Decode(error)) => {
        if let Some(message) = error.unvalidated::<Message>() {
            println!("{}", message.id()?);
        }
    }
    Err(error) => return Err(error.into()),
}
```

**1. The response is a 503 carrying `x-should-retry: false`.**
No retry happens. A 5xx status is normally retried, along with 408, 409, 429, timeouts and connection errors, but the `x-should-retry` header outranks the status.

**2. Every attempt comes back as 429 Too Many Requests.**
The SDK retries, and the call then fails with a rate limit. `CallError::Api` holds errors from the API, and the guard comparing `error.kind()` with `ApiErrorKind::RateLimit` selects the arm that prints the message. Failures with no arm of their own reach the last one and are passed on.

**3. The response doesn't match the `Message` type.**
The call returns `CallError::Decode`. `unvalidated::<Message>()` yields an `Option`, and the value inside is read field by field. The ID comes from the fallible method `message.id()?`, whereas a validated message exposes the struct field `message.id`.

**4. Elsewhere in the program, `client.messages().batches().create()` times out.**
The SDK doesn't send it again. Some create methods, this one included, are retried only following a 429 or a failure to connect, so that duplicate resources aren't created.